JSON key order and `cache_control` markers both sit on the ignored list of the Claude API's preserved-thinking check. That check matches each replayed `thinking` block's `signature` against the system prompt, tools and messages that came before it, on models including Claude Mythos 5.2 and Claude Opus 5.5 or later. A marker can be added in one request, moved in the next and removed after that without counting as an edit. Emitting an object's keys in a new order is equally harmless.